# Design note: fallback credit across cloud platforms

Our service calls Claude through several platforms and will use fallback credit, the beta feature in which a refusal returns a token that a retry on a fallback model redeems. Availability is broad. The Claude API, Claude Platform on AWS, Microsoft Foundry, Amazon Bedrock (with bedrock-runtime) and both the Anthropic managed and Google managed versions of Claude Models on Google Cloud offer it in beta. The differences below shape the design.

**Choice of beta.** Any of `fallback-credit-2026-07-01`, `fallback-credit-2026-06-01`, `server-side-fallback-2026-07-01` and `server-side-fallback-2026-06-01` yields token fields on a refusal, and the first request and the retry needn't use the same one. We default to `fallback-credit-2026-07-01`, the only one with the token's object form and the `usage.fallback_credit` outcome.

**A beta to keep off two platforms.** Amazon Bedrock and Google managed Google Cloud answer `server-side-fallback-2026-07-01` with a 400 error. That beta has a benefit elsewhere: its tokens let a retry remove (never replace) `thinking`, `output_config.effort` or `output_config.task_budget` when the fallback model rejects the value. Other tokens leave no valid retry for a rejected setting, effort and speed aside, so that path retries without a token.

**Token binding.** Those same two platforms have no workspaces and bind each token to the caller identity.

**Effort changes.** Changing, adding or removing the top-level `output_config.effort` is allowed on the Claude API, Claude Platform on AWS and Microsoft Foundry. It isn't allowed for tokens from a message thread, or for retries that must also omit `thinking` or `output_config.task_budget`.

**Parsing.** The `fallback_has_prefill_claim` field, which signals with `true` that a retry can continue the response, can be missing on some cloud platforms while the token has a value. The parser treats it as optional.